# Decision guide: when MCP tunnels are the feature to look at

MCP is an open standard, and an MCP server is a server that Claude connects to using that standard. MCP tunnels are the Anthropic feature for one particular placement of such a server: inside an organization's private network.

Two questions show whether a situation matches the feature.

**Is the thing that Claude needs to reach an MCP server?** The far end of an MCP tunnel is an MCP server. A team that describes its goal as "let Claude reach our internal system" should first confirm that the system is available as an MCP server, because that is what a tunnel connects Claude to.

**Does that server run inside the organization's private network?** Location is the defining condition. MCP tunnels exist to link Claude with MCP servers that sit within a private network.

| Question | Answer that points to MCP tunnels |
|---|---|
| What does Claude need to connect to? | An MCP server |
| Where does the server run? | Inside the organization's private network |

When both answers match the table, MCP tunnels are the feature built for the job. The MCP tunnels documentation is part of the Claude Platform docs. It moved there from the Claude apps docs, so the Claude Platform docs are the place to read about the feature in detail.